Knowing that a service "runs on AWS" is not enough to pick the right identifier for Claude Opus 4.6, because the route matters. If the code calls the InvokeModel or Converse API on the `bedrock-runtime` endpoint, it is on Amazon Bedrock and needs `global.anthropic.claude-opus-4-6-v1`. If it goes through Claude Platform on AWS, it needs `claude-opus-4-6`, a string shared with Microsoft Foundry, the two Claude Models on Google Cloud offerings, and the Claude API.